REVIEW.md, the review instructions of the anthropics/terraform-provider-anthropic repository, lists two kinds of change that match its definition of a breaking change yet do not block a pull request. One is an error moved from apply to plan, and the other is a break that comes with a state migration. Each case has conditions, and the pull request has to show that they hold. If a condition is not met or not shown, the change is a break like any other. The same is true of any part of the change that goes further than its case covers.